Two model families gained +30 and +15 points respectively from prompt edits in measured evals, and each gain belonged only to the model it was tuned on. A separate measurement found one newer model whose failure mode was out of the prompt's reach entirely. Developers migrating a Claude-powered app to a cheaper configuration should therefore treat a tuned prompt as tied to its model. The rule these results support is that prompt wins do not transfer across models.